Server-side fallback and client-side fallback are the two ways Claude Platform documents for falling back after a refusal. Server-side fallback works through the `fallbacks` field in the request. Client-side fallback works through middleware in the SDKs. Each has its own reference material: requests and responses for the server-side form, and middleware names, options, and retry rules for the client-side form.